**Q: To find the latest Claude model, I scanned the Go package for the highest-numbered `ModelClaude` constant. Good trick?**

It can mislead you. The typed `anthropic.ModelClaude*` constants in the Claude API Go SDK (predefined names that stand for model ids) lag behind model launches. The release you have installed may define them only for previous-generation models, so the highest number you find could be an older model.

A constant's existence is no reason to pick a model. Choose by need instead, then pass the plain string id, as in `Model: "claude-opus-5-6"`. Claude Opus 5.6 is the recommended default, `"claude-fable-5-2"` selects Fable as the most powerful model, and `"claude-sonnet-5-6"` or `"claude-haiku-5-5"` are the current cheaper tiers. String ids work for every model on every SDK version.